**How the commerce-agents runtime stops a long run of tool calls**

A model in a tool loop can keep requesting tools round after round, so the reference shopping and merchant agents in anthropics/commerce-agents put a ceiling on it. When the number of tool rounds reaches the configured limit, the runtime makes the next round one without tools. The limit is the value `max_tool_iterations`, which is defined in `commerce_common/config.py`.